**Fast mode pricing**

Fast mode, the Claude API beta requested with `speed: "fast"` and `fast-mode-2026-02-01`, multiplies every token rate by 2.0 under the list prices of October 16, 2026. The multiplier covers all four rates: input, cache write, cache read and output. Among Claude Opus 5.5, Sonnet 5.5 and Haiku 5.5, the mode runs on Opus 5.5 alone. The Claude Cookbook's latency optimization notebook stores the factor as a Python constant:

```python
FAST_PRICE = 2.0  # fast mode multiplies every rate by this
```